Dreams, which Claude Platform offered as a research preview, extended its list of supported models on November 9, 2026. The addition was Claude Fable 5.2, model ID `claude-fable-5-2`, which Anthropic launched that same day for demanding reasoning and long-horizon agentic work. The release note on Dreams named Claude Fable 5.2 as the newly supported model.